**The `/model` command in Claude Code**

`/model` is a command typed directly inside a Claude Code session, and it is the simplest way to change the Claude model in use. Entering it opens an interactive menu of models. You choose the one you want from that menu, and the change takes effect immediately. The command works in Claude Desktop as well as in the terminal.

```text
/model
```